A developer who has just created a monthly report job in Claude Managed Agents (beta) can check that it works today, without waiting for the first cron occurrence. The job is a scheduled deployment, and a manual run starts a session for it right away. Over HTTP the request is `POST /v1/deployments/{deployment_id}/run` with the `managed-agents-2026-04-01` beta header. In the Python SDK the equivalent call is `client.beta.deployments.run(id)`.

```bash
curl -fsSL -X POST "https://api.anthropic.com/v1/deployments/$DEPLOYMENT_ID/run" \
  -H "x-api-key: $ANTHROPIC_API_KEY" \
  -H "anthropic-version: 2026-10-21" \
  -H "anthropic-beta: managed-agents-2026-04-01"
```